**I'm new to insurance and was reading the sample Acme Insurance claims manual in Anthropic's claude-cookbooks repository. It mentions some model law about treating claimants fairly. What does it say an insurer actually has to do?**

The law it names is the NAIC Unfair Claims Settlement Practices Model Act. The sample manual, written for the made-up insurer Acme Insurance, says in Section 8.1 that all claim handling must comply with that act as adopted in each state. It summarizes five core obligations:

- Acknowledge claims promptly.
- Investigate them promptly and fairly.
- Affirm or deny coverage within a reasonable time.
- Offer a fair settlement when liability is reasonably clear.
- Explain any denial in writing, citing specific policy language.

That list is the manual's own summary of the act, and the file itself is sample data.